**I need a single response of about 200k tokens. My plan is Claude Fable 5.2 on the Message Batches API with the long-output beta. Will that fly?**

Plan on a different model. Claude Fable 5.2's maximum output is 128K tokens, which is the limit on the synchronous Messages API. The beta header you mean, `output-300k-2026-03-24`, allows up to 300k output tokens on the Message Batches API, but Claude Fable 5.2 isn't among the models listed for it. Claude Opus 5.6 and Claude Sonnet 5.6 are absent as well.

The listed models are Claude Opus 5.5, Opus 5, Opus 4.8, Opus 4.7, Opus 4.6, Sonnet 5.5, Sonnet 5, Sonnet 4.6, and Haiku 5.5. For a 200k-token response, send a batch request to one of those nine with the header set.